The only marketer at a skincare startup has a launch coming up and a long list: a mockup of the new box, product photos, listing cards for online marketplaces, and a set of ads for social feeds.

All of that falls under `krea-marketing`, one of the skills in the Krea plugin for Claude. Its description says it is for marketing and paid-social creative, and names these uses:

- packaging design and mockups
- product photoshoots
- marketplace cards
- static, UGC (user-generated content), and video ads
- campaign key visuals
- ad storyboards
- product launches

Her box mockup matches the first item, her photos the second, and her listing cards the third. For the social ads, `krea-marketing` covers still and video formats, along with storyboards for planning them. The launch itself is also a named use.